**Comparison: human-executed CTEM and Kai's autonomous cycle**

The Kai case study on claude.com contrasts two ways of running Continuous Threat Exposure Management (CTEM), the industry process of identifying, prioritizing, validating, and remediating exposures. Kai is a cybersecurity startup whose platform uses Claude as its analysis layer. The backdrop, as the case study tells it, is that AI has made attackers fast: exploitation that once followed discovery by weeks now follows in hours, sometimes minutes.

| Aspect | CTEM executed by humans | Kai's platform |
|---|---|---|
| Investigation | Findings wait on a human security team | Multiple investigative agents correlate data pulled autonomously from scanners, logs, asset inventories, and threat feeds, separating true exposures from noise |
| Moving work forward | Each phase that needs human investigation or coordination becomes a bottleneck | Remediation plans for validated exposures go to the responsible owner, with ticketing and verification built in |
| Zero-day and supply-chain response | Days or weeks | A few minutes |

On prioritization, Kai scores severity in the context of the environment, weighing network reachability, vulnerability chaining, and real-world exploitability.

The difference in pace matters because a stalled cycle leaves the vulnerability exploitable. The case study holds that this time gap cannot be closed by human-led workflows alone. It reports that in Kai's faster response the platform autonomously identified all affected assets, generated mitigation steps, and launched threat hunting. It also records that Kai delivered a remediation solution within minutes when threat intelligence flagged a new supply chain attack.